An engineering manager wants two agents for her web team, one to review code and one to look at slow spots, and she worries that both will come back generic. The AI-Assisted Agent Generation Template in the plugin-dev plugin (anthropics/claude-plugins-official) advises stating project context and output expectations in the request to Claude. Its example of project context names the stack and ties the checks to it:

```
"Create a code review agent. This project uses React and TypeScript, so the agent should check for React best practices and TypeScript type safety."
```

Its example of output expectations describes what the agent's findings should contain:

```
"Create an agent that analyzes performance. It should provide specific recommendations with file names and line numbers, plus estimated performance impact."
```

She writes her two requests on these patterns, naming her team's frameworks in one and the details she expects in the other.